**Our Java service logs Anthropic SDK spans locally. Whose instructions do I follow to ship them to our observability platform?**

Follow OpenTelemetry's. The Anthropic SDK emits spans inside your application, and your application's exporter is the part that sends them out. Going from local output to a real backend therefore means replacing the console exporter with an OTLP exporter that points to your platform.

For Java, the setup is on OpenTelemetry's SDK configuration page: https://opentelemetry.io/docs/languages/java/configuration/. The other languages have exporter pages instead, covering Python, TypeScript, .NET, Go, PHP, Ruby and Rust. Python's is https://opentelemetry.io/docs/languages/python/exporters/, and TypeScript's sits under `js`, at https://opentelemetry.io/docs/languages/js/exporters/. Your Claude calls stay as they are, since the SDK uses the tracer provider (the object that creates spans and feeds the exporter) that your application registers.